The CoinMarketCap plugin for Claude lists 22 tools on its Claude marketplace page, and seven of them have names that refer to quotes, information, metrics or search. Five begin with `get_`: `get_crypto_quotes_latest`, `get_crypto_info`, `get_crypto_metrics`, `get_global_metrics_latest` and `get_global_crypto_derivatives_metrics`. The other two begin with `search_`: `search_cryptos` and `search_crypto_info`. The listing gives the tools by name only.